Experimental features and new model capabilities can be used on the Claude API ahead of their inclusion in the standard API. Linked billing, which charges requests to a customer's own Claude organization, is one such feature in beta, and a request that sends its `billing_policy` field must include `user-profiles-billing-2026-10-01`. The mechanism that opens this early access is called a beta header.